A data analyst has Claude collect supplier price sheets from the web. Her script saves each download under the name the site gave it, runs any script it finds, and posts page titles and links straight into a team channel.

Each of those steps trusts content that a page controls. With the beta browser toolset (`browser_toolset_20260801`) in the Anthropic TypeScript SDK, everything a page returns counts as untrusted, including titles, URLs, file names and downloaded files. None of it should be executed, stored as trusted or forwarded without a check, so she needs to stop running downloads and add her own checks before saving or posting anything.

URLs need extra care. The SDK does not redact them: they reach the model and the `confirm` approval function in full, along with any credentials and `data:` bodies that they contain.